`allowedMcpServers` is an allowlist setting in Claude Code's `managed-settings.json`, not in Claude Desktop's managed-configuration schema. For third-party (3P) deployments, Claude Desktop v1.46388.1 (2026-09-04) changed it to govern only the MCP servers that users add themselves. As a result, a server from a `managed-mcp.json` file that the allowlist used to filter out began to load. The way to keep such a server off is `deniedMcpServers`.